**Q: We still use fast mode on Claude Opus 4.8. Once it goes away, I assume requests just drop back to normal Opus 4.8, so there's nothing for us to do?**

**A:** That assumption is wrong, because there is no fallback. The Claude Desktop v4.16336.0 release notes (2026-11-03) deprecated fast mode for Claude Opus 4.8 as of October 30, 2026, and set its removal for November 30, 2026. After the removal, a fast mode request on Opus 4.8 returns an error. It is not served by standard Opus 4.8 instead. Anything that sends fast mode requests to Opus 4.8 therefore has to stop doing so, or it fails from that point on.